**`claude_code_oauth_token` input of the Claude Code GitHub Action**

`claude_code_oauth_token` is an optional input that authenticates the Claude Code GitHub Action with a Claude subscription. Its value is an OAuth token, which you generate with this command:

```bash
claude setup-token
```

Save the token as a GitHub Secret, never in a commit, and reference that secret from the input under `with:`. When this input is used, `anthropic_api_key` is not required, and runs use the subscription instead of API billing.